**Q: Got `human_review_on_with_external_storage` from Anthropic's beta Workspaces API. How do I get past it?**

Change one of two settings under `inference_data_privacy`: set `human_review` to `disabled`, or set `safeguards_storage` to `internal`. This HTTP 400 error appears when a request would leave the Workspace with `safeguards_storage` set to External Storage while `human_review` is enabled, and Anthropic doesn't offer human review of data in a customer's own storage.

If you choose to disable human review, look at `inference_data_privacy.transcripts_storage` as well. A different 400 error, `transcripts_storage_required`, covers a request that would leave `human_review` disabled and `transcripts_storage` not set to External Storage.